New hires at a regional architecture firm keep asking Tomasz, the office manager, the same thing on their first day: when they open Claude, should they pick the chat option or the other one? He would like to stop explaining the difference.

The firm is on a Claude Team plan, where Unified Claude, which joins chat and Claude Cowork in a single conversation, is now generally available. Once Unified Claude is on for the organization, members begin every conversation as a chat and are no longer asked to choose between chat and Claude Cowork. The decision the new hires were struggling with disappears. If a request later needs code to run or files to be handled, Claude carries on in the same conversation in the cloud. An admin enables this through "Chat and Cowork unified" in Organization settings > Capabilities.